**Matching a .NET need to a UI stack for the Zoom Video SDK**

An app already built on WinForms should stay there and add a C++/CLI wrapper (the bridge from C# to the native SDK), with "Natural integration" given as the reason. A project that wants a modern .NET UI with XAML and data binding is pointed to WPF with the same kind of wrapper. If the .NET app must be cross-platform, the advice is softer: "Consider Avalonia", since it resembles WPF yet is cross-platform. These recommendations come from the UI Integration Guide for Zoom Video SDK Windows in the Zoom plugin of Anthropic's knowledge-work-plugins repository.